**At home, Claude Code's "Request too large" error shows a size breakdown. Through our company gateway it's generic. Why?**

The wording depends on the route. When the request goes straight to the Claude API and the API itself rejects it for exceeding the 32MB request limit, Claude Code measures the conversation and picks a message based on whether recovery can work. That is where details such as `20.1MB of about 33.4MB is images or documents` or `compacting cannot make it fit` come from.

Through a proxy, gateway, or cloud provider, you get only the general message:

```text
Request too large (max 32MB). Accumulated images and attachments in the conversation pushed the request over the limit. Run /compact, or double press esc to go back and remove attachments.
```